Confirmation of a pregnancy ends dosing at once, and follow-up then continues until the outcome is known: live birth, miscarriage, elective termination, ectopic pregnancy or stillbirth. Tracking to outcome also extends to a male participant's partner. The baby's health at birth is recorded only with the participant's consent, and participation in any existing pregnancy registry for the intervention is encouraged without being required. This handling is written into subsection 8.3.9 by the clinical-trial-protocol skill in Anthropic's anthropics/healthcare repository.